`files-api-2025-04-14` was the beta header for the Claude Files API, the service that stores uploads for use in Messages API requests. The Files API has left beta, so current TypeScript code omits that header and calls the methods on `client.files` directly. Working this way requires version 0.119.0 or later of the TypeScript SDK, `@anthropic-ai/sdk`.

```typescript
import Anthropic from "@anthropic-ai/sdk";

const client = new Anthropic();

for await (const f of client.files.list()) {
  console.log(`${f.id}: ${f.filename}`);
}
```